After a meeting, a technical writer returns to the Claude Code VS Code extension and finds a clock icon in the prompt box with no number beside it. That icon is the prompt cache clock, and it appears without minutes in two cases: when the countdown has run out, and right after the conversation is compacted. It stays that way until the next response.

If the countdown ended, the cache has likely expired, and the next response can be slower and more expensive while it rebuilds.

When the five-minute lifetime keeps lapsing between messages, he can choose the TTL, meaning the cache lifetime, himself. Setting `promptCacheTtl` to `1h` covers the main conversation and requires Claude Code v2.1.242 or later.